**Rewording an old message in a conversation with thinking**

Consider an application that rewrites the user's first message on a later turn while still sending back the model's thinking blocks. Whenever a thinking block returns, the API verifies that everything before it (system prompt, tools, and messages) is unchanged, and this request fails that test. Claude Opus 5.5 might let it through. On Claude Opus 5.6, the Messages API responds by default with a 400 error reading "bound to a different conversation". Look for edits of this kind ahead of a migration.